**Q: We've run OAuth-protected APIs for years and mostly trusted any token from our own authorization server. Does an MCP server need to look at the audience too?**

It does. The Model Context Protocol (MCP) authorization specification (2026-07-28) requires that MCP servers MUST accept only tokens specifically intended for themselves. A server MUST reject a token that does not include it in the audience claim, or otherwise verify that it is the token's intended recipient. Coming from a familiar issuer is therefore not enough, because the token also has to be meant for this particular MCP server. The concern behind the rule is that a server accepting tokens issued for other resources can be accessed without authorization or otherwise compromised by an attacker.